**Counting paths that a file rewind refused to touch**

During a file rewind in the Claude Agent SDK for TypeScript, safety guards can refuse to restore or delete certain paths. Release 0.3.216 gave applications a way to see how many paths were refused in this way. The number comes back in the response to `rewindFiles`, in an optional field whose name is `skippedLinks`.